**Q: We already use CMake everywhere and nobody here knows either toolkit. I gather CMake works for a Linux Zoom SDK app in both Qt and GTK, and neither is rated easier to learn. Is that so?**

Both points are right, according to the Qt vs GTK comparison in the Zoom plugin's "SDK Wrappers and GUI Integration" guide in Anthropic's knowledge-work-plugins repository. Qt apps build with CMake or qmake, and GTK apps build with CMake, so CMake covers either choice. The guide rates the learning curve as "Moderate" for both toolkits.

Appearance is one place where they differ. The comparison gives Qt a platform-native look and feel, while a GTK app follows the GTK theme.